Zoom Scheduler's granular OAuth scopes begin with the prefix `scheduler:`. In the Zoom plugin's scopes reference, each Scheduler API endpoint comes with a pair made of an unsuffixed scope and an `:admin` variant; a `:master` variant is not listed. The analytics and Routing Forms endpoints illustrate the pairing:

```
Report analytics      scheduler:read:analytics, scheduler:read:analytics:admin
get routing response  scheduler:read:routing, scheduler:read:routing:admin
```